**Q: Experienced litigator here. Which cases does the ip-legal takedown skill cite for bad-faith DMCA notices?**

The loud gate, the warning that the takedown skill in anthropics/claude-for-legal's ip-legal plugin shows before a notice is delivered, says that people have been sued, and have lost, for bad-faith takedowns. It cites three cases for that claim:

- *Lenz v. Universal*, 801 F.3d 1126 (9th Cir. 2015)
- *Online Policy Group v. Diebold*, 337 F. Supp. 2d 1195 (N.D. Cal. 2004)
- *Stephens v. Clash*, 796 F.3d 281 (3d Cir. 2015)

They accompany the gate's warning that 17 U.S.C. §512(f) creates liability for knowing material misrepresentations. The skill separately requires any case citation included, for example in internal memoranda around a notice, to be verified on a legal research tool.